**Q: I assumed that making a custom animated background with Backdrop for Claude Desktop costs money, and that otherwise you're stuck with the gallery. Is that right?**

No, that assumption is mistaken. Backdrop, the plugin that BasaltLabs offers in the Claude marketplace, lets users make their own animated background for Claude Desktop for free. Once you have made one, you can share it. The listing presents two routes side by side. One is to pick an existing background from the open gallery and paste its command, so that it moves behind your chat in the Code tab. The other is stated as "make your own for free and share it."